Cloud platform users upgrading from Claude Sonnet 5.5 should begin by confirming their platform's model ID and setup for Claude Sonnet 5.6, ahead of any code updates. To learn what the upgrade would break without having any code modified, a developer can hand the check to Claude with a `/claude-api` prompt:

```text
/claude-api list what breaks moving to claude-sonnet-5-6. Don’t edit code.
```